Two features are on the roadmap of a real-estate listing platform: overnight bulk generation of neighborhood guides and an ongoing assistant conversation for agents. A developer plans Message Batches for the first and message threads for the second. She has also added the Claude API beta that lets long answers pause and continue, and she reasons that its zero data retention (ZDR) eligibility now extends to both.

It does not. The beta is Resumable Messages, enabled with the `resumption-2026-10-08` header, and it is eligible for ZDR, with a model's own data retention requirements still applying. Message threads and Message Batches, however, aren't eligible for ZDR, and that holds whether or not Resumable Messages are used with them. Adding resumption to a batch or a thread leaves it ineligible, and removing resumption changes nothing either. Her design notes should mark both planned features as outside ZDR.